A developer whose coding, agent, or enterprise workload is well scoped has a Claude model designed for that kind of job. Its rates are $2 USD per million tokens of input and $10 USD per million tokens of output, and it has been available since December 21, 2026. The model's name is Claude Sonnet 5.6, and the ID to send in a Claude API request is `claude-sonnet-5-6`.